Resolution tiers set each Claude model's maximum native image resolution, given as a long-edge limit and a limit on visual tokens (28×28-pixel patches). The high-resolution tier covers Claude 4.7 and later models, with 2,576 px and 4,784 visual tokens. The standard tier covers all other models, with 1,568 px and 1,568 visual tokens. High-resolution support is automatic, needing neither a beta header nor a client-side opt-in.